# Decision Guide: Choosing the Standard Plugin Pattern for Claude Code

The plugin-structure skill in Anthropic's plugin-dev plugin (repository anthropics/claude-plugins-official) describes a "standard" plugin pattern that combines commands, agents, skills and hooks in one plugin. Its illustration is a plugin called `code-quality`. The questions below match the four situations for which the skill recommends this pattern.

- **Is the plugin a production plugin meant for distribution?** The pattern fits. One of its key points is a complete manifest with all recommended metadata fields.
- **Is it a tool for team collaboration?** Team tools are on the list. A related key point is rich skills, which carry references and examples for detailed information.
- **Does it have to enforce consistency?** This is another listed case. The pattern's automation point is that hooks enforce standards automatically.
- **Is it a complex workflow with multiple entry points?** The skill names this case as well. The two remaining key points are having multiple components (commands, agents, skills, hooks) and integration, meaning that the components work together cohesively.

The `code-quality` example shows automatic enforcement in concrete form. Its `hooks/hooks.json` registers a `Stop` hook that runs a bash script, `hooks/scripts/validate-commit.sh`, whose job is to validate code quality before a task completes:

```json
"Stop": [
  {
    "matcher": ".*",
    "hooks": [
      {
        "type": "command",
        "command": "bash ${CLAUDE_PLUGIN_ROOT}/hooks/scripts/validate-commit.sh",
        "timeout": 45
      }
    ]
  }
]
```

Here `${CLAUDE_PLUGIN_ROOT}` is the portable path reference used to locate the script within the plugin.